# Review comments on a team's setup notes for Claude Desktop SSH sessions

A teammate drafted these notes for running Claude Code on a Linux server from Claude Desktop over SSH:

```
SSH host:  ssh -J jump.example.com dev@build.example.com
Host key:  accept whatever appears
Worktrees: no way to move them
```

**Line 1.** The **SSH host** field takes an `ssh` command only when it sets a port, a user, or a key file, as in `ssh -p 2222 -i ~/.ssh/id_ed25519 dev@build.example.com`. The `-J` option falls outside that. Put the setting in a `Host` entry in `~/.ssh/config` and enter the entry's name, such as `devbox`. A plain `user@hostname` address is the third accepted form.

**Line 2.** A host key proves which machine you've reached, so compare the fingerprint shown by Desktop or `ssh` with that of the machine named, which here may be the jump host. Ask its manager for the fingerprint. On a Linux or macOS machine you manage, run this at the console or over an already trusted connection, using `ecdsa` or `rsa` in place of `ed25519` for those key types:

```
ssh-keygen -lf /etc/ssh/ssh_host_ed25519_key.pub
```

On a match, select **Trust and connect** or **Trust new key**, or answer `yes` in the terminal. Otherwise don't connect, because the connection may be intercepted.

**Line 3.** Worktrees (separate working copies of the project) can be moved. In the environment selector, hover over the connection under **SSH** or **Other machines**, click the gear icon, select **Edit connection…** if shown, set **Worktree folder** to something like `~/worktrees`, and select **Save changes**. They stay inside the project folder on a Windows remote machine, or when the organization restricts session folders.